**Some Claude Code analytics records have no email address**

*My script groups Claude Code Analytics API records by email. I assumed every record had one, but some don't. How are people identified?*

Identity lives in the `actor` field, and it comes in two forms. A `user_actor` carries `email_address` and represents someone who authenticates through OAuth, which is the most common case. An `api_actor` carries `api_key_name` and represents someone who authenticates with an API key. Your records without an email are the second kind.

An OAuth user appears like this:

```json
"actor": {
  "type": "user_actor",
  "email_address": "developer@example.com"
}
```

Have the script check the actor's `type`, then group by `email_address` for `user_actor` records and by `api_key_name` for `api_actor` records.